The proposed changes in a Claude API cost-optimization report (`/claude-api cost-optimize`) come as one diff per lever, a lever being a single cost-cutting technique. Keeping the diffs separate lets each effect be attributed to the lever that caused it. They are numbered in application order: free wins such as prompt caching and batch processing come first, effort and budget changes follow, and model choice comes last.